**Q: I set `enabled = false` under `traces` on my Anthropic telemetry destination, later removed that line, applied, and traces are still off. Why?**

A: In the Anthropic Terraform provider, removing `traces.enabled` from the configuration of an `anthropic_beta_telemetry_destination` makes the destination keep its current value, which in your case is false. The argument sets whether the destination receives traces. It defaults to true on create, and it cannot be null. Turning traces back on requires setting `enabled = true` explicitly:

```terraform
traces = { enabled = true }
```